`client.beta.environments.work` holds the two SDK helpers that a webhook-triggered drain combines for a Claude Managed Agents self-hosted environment. `poller(...)` yields work items it has claimed from the environment's queue. `worker(workdir="/workspace")` returns the worker whose `handle_item` services each of them. TypeScript writes the second helper as `worker({workdir})` and names the method `handleItem`.

```python
async for work in client.beta.environments.work.poller(
    environment_id=environment_id,
    environment_key=environment_key,
    block_ms=None,
    reclaim_older_than_ms=2000,
    drain=True,
    auto_stop=False,
):
    await client.beta.environments.work.worker(workdir="/workspace").handle_item(
        work_id=work.id,
        environment_id=environment_id,
        session_id=work.data.id,
        environment_key=environment_key,
        work_secret=work.secret,
    )
```